Lead scoring lives in one place in Anthropic's Small Business plugin. The HubSpot fields to read, the four-dimension scoring model, the fetch of note bodies for urgency, the guard against flat scores and the enrichment step all belong to `lead-triage`. When building a daily call list, Claude is told to reuse that workflow rather than recreate it, and then to gather each surviving contact's last 3 emails from Mail for talking points. These instructions come from the first step, the pipeline scan, of the `call-list` skill.